**Q: After a dropped connection, my TypeScript Agent SDK host reconnects to a session that's still running. I remember having to wait for some task to start or finish before I knew what was in the background. Still true?**

Not on Agent SDK v0.3.239 or later. When your host sends a repeated `initialize` control request to a running session, such as by calling `reinitialize()` after a transport gap, Claude Code follows the response with a `background_tasks_changed` message. That message is a snapshot of the current live set of background tasks, and it is sent even when the set is empty. Replace your cached set with its `tasks` array and you know what is running without waiting for the next membership change.

Your memory matches older releases: before Agent SDK v0.3.239, Claude Code sent no snapshot after a repeated `initialize`.